**Mapping Claude API responses onto my library's own result type, I ran into an array called `input_transformations`. None of my code reads it. OK to leave it out?**

Keep it in. A library, proxy or gateway that relays Claude API responses should hand the `input_transformations` array back to the caller, whether or not the middle layer has any use for it. Give your result type a place to carry the array.

Two related things should also reach the caller on Claude models with preserved thinking. One is every thinking block whose text is empty. The other is the 400 error from the prefix check, the error a request can get when a change to the system prompt, tools or an earlier message has invalidated later thinking.